**Computer toolset `tool_use` blocks**

`BetaComputerScrollToolUseBlock`, `BetaComputerWaitToolUseBlock`, `BetaComputerScreenshotToolUseBlock` and `BetaComputerZoomToolUseBlock` are tool use blocks for the computer toolset in the Claude API beta Messages reference. They share one layout: `type: "tool_use"`, an `id` string, a tool-specific `input`, a `name` equal to the member tool's name ("scroll", "wait", "screenshot" or "zoom"), `toolset_name: "computer"`, and an optional `caller` of type `BetaToolUseCaller`.

```json
{
  "type": "tool_use",
  "id": "example_id",
  "input": { "duration": 5 },
  "name": "wait",
  "toolset_name": "computer"
}
```